A public-library software vendor is writing the request parser for its token endpoint and needs the exact fields that arrive when a Claude agent asks for access.

With workload authorization grants in Claude Managed Agents (beta, by request), Anthropic makes a form-encoded `POST`. Line breaks here are only for readability:

```http
POST /token HTTP/1.1
Host: auth.example.com
Content-Type: application/x-www-form-urlencoded

grant_type=urn%3Aietf%3Aparams%3Aoauth%3Agrant-type%3Ajwt-bearer
&assertion=eyJhbGciOiJFUzI1NiIs...
&resource=https%3A%2F%2Fmcp.example.com%2Fmcp
&scope=tickets%3Aread
```

The `assertion` parameter carries the grant, a signed JWT naming the agent and its organization. No client ID or secret comes with it, and `scope` might be missing. The `resource` parameter holds the value from the vendor's protected resource metadata. Before issuing a token, the server must confirm that `resource` identifies an MCP server this particular customer is allowed to use.